# Calling the Anthropic Admin API without an SDK: URL, key and header

Some Admin API requests have to be written by hand. The older usage and cost reports, `GET /v1/organizations/usage_report/messages` and `GET /v1/organizations/cost_report`, are legacy yet still supported, and the Anthropic SDKs do not include them. Three decisions that an SDK normally hides then fall to the developer.

**The URL.** All Admin API paths live under `https://api.anthropic.com/v1/organizations/*`. The same prefix holds the rest of organization management, from members, roles and invites to workspaces, API keys, rate limit reports, service accounts, workload identity federation and customer-managed encryption keys. Nothing under it sends messages.

**The key.** Most Admin API endpoints take one of two API keys:

- an Admin API key, which begins with `sk-ant-admin` and which organization admins create in the Claude Console;
- an organization-scoped API key linked to a user or service account.

The default SDK client and the `ant` CLI look for the key in `ANTHROPIC_API_KEY`, so a hand-written request can read the same variable. A workspace-scoped key is the wrong choice: apart from `GET /v1/organizations/me`, these endpoints do not accept it. The reverse limit also applies, in that neither an Admin API key nor an OAuth token with only the `org:admin` scope works on the Messages API.

**The header.** Either of these lines authenticates the request:

```text
x-api-key: sk-ant-admin...
```

```text
authorization: Bearer sk-ant-admin...
```

The API accepts an API key in both positions. SDK and CLI releases that send API version `2026-10-21` choose the second form. When comparing a raw request with traffic captured from such a release, a `Bearer` header is therefore no proof that an OAuth token is in use; it may well carry an API key.